Two agents are on a logistics developer's list. One summarizes daily shipment exceptions, and the other carries out a long, difficult overhaul of a legacy routing codebase. The open question is which model each should run on. In Claude Managed Agents, the model is part of the agent config, the reusable, versioned definition that also holds tools, skills and the system prompt.

The recommended default choice is `claude-opus-5-6`, which fits the shipment summary. For the hardest long-horizon work, the choice is `claude-fable-5-2`, the model ID for Claude Fable 5.2, and the routing overhaul falls in that category. The developer therefore writes `claude-opus-5-6` in the first agent config and `claude-fable-5-2` in the second. Environments are reusable across agents, so both configs can run against the same environment.